**Why do the ZDR instructions for Amazon Bedrock show two different ways to change data retention? Can't I pick whichever is easier?**

They aren't alternatives, because each endpoint has its own retention setting. To offer zero data retention (ZDR) on Claude, set `bedrock-runtime` to `none` with the AWS CLI:

```bash
aws bedrock put-account-data-retention --mode none --region us-east-1
```

For `bedrock-mantle`, send the request under "Set account-wide data retention in a specific Region" in AWS's data retention guide, with the mode `none`, and change any project that has its own mode.

Repeat this in each region you use, only in accounts that have ZDR, and note the current mode first. Leave the mode alone if the account or project serves Claude Fable or a checked model's `allowed_modes` lacks `none`. For Enterprise Frontier Safeguards setups, ask your Anthropic account team first.